# How to Discover Agent Skills in a Locally-Running Agent

Discovery is the first step in adding Agent Skills support to an AI agent or development tool. It happens at session startup, when the agent finds every available skill and loads its metadata.

1. **Pick the scopes.** Most locally-running agents scan at least two. Project-level skills are found relative to the working directory and are specific to one project or repository. User-level skills are found relative to the home directory and are available across all of that user's projects.

2. **List the directories.** In each scope, consider scanning both your client's native location and the `.agents/skills/` directory, which serves cross-client interoperability:

```
<project>/.<your-client>/skills/
<project>/.agents/skills/
~/.<your-client>/skills/
~/.agents/skills/
```

3. **Identify the skills.** Inside each of those directories, look for subdirectories that contain a file named exactly `SKILL.md`. Both `~/.agents/skills/pdf-processing/SKILL.md` and `~/.agents/skills/data-analysis/SKILL.md` would be discovered. A `README.md` placed loose in `~/.agents/skills/` is ignored because it is not a skill directory.

4. **Prune the search.** Skip directories that will not hold skills, such as `.git/` and `node_modules/`. You can optionally respect `.gitignore`, which keeps the scan out of build artifacts.

5. **Bound the search.** Large directory trees can lead to runaway scanning, so set reasonable limits. Example values are a maximum depth of 4-6 levels and a maximum of 2000 directories.

Replace `<your-client>` with the name of your own agent or tool when you build the list in step 2.